**We pulled all of a group's skill shares at once. Will the audit feed tell me which skills were affected?**

Yes. The Compliance API activity feed (`GET /v1/compliance/activities`) logs a `group_skill_shares_revoked` activity when an RBAC (role-based access control) group's skill shares in one organization are revoked in bulk. Two optional arrays identify what was affected: `skill_ids` holds the tagged IDs of the skills, and `plugin_ids` holds the tagged IDs of the plugins whose share with that group ended. The `revoked_count` number covers both kinds, since it equals the size of `skill_ids` plus the size of `plugin_ids`. If `revoked_count` is larger than the length of `skill_ids`, the difference is plugins. The `group_id` field tells you which group lost the shares.